# Return values as the driver's language

Claude never touches the browser directly when it works through the beta browser toolset in the Python or TypeScript SDK. A driver, meaning a subclass of `BetaAbstractBrowserToolset20260801`, performs each action in a method called a member, and the SDK converts the member's return value into the `tool_result` that Claude reads. Choosing the right return type is therefore how a driver communicates.

The members fall into five families. The visual pair, `screenshot` and `zoom`, hands back a `BetaScreenshotResult`, and Claude receives a single image block. The `navigate` member hands back a `BetaBrowserNavigateResult`, which the SDK renders in the fixed pattern `Navigated to {url} — {title} (HTTP {status})`.

The tab family is the quietest. Both `new_tab` and `switch_tab` return one tab entry, `list_tabs` returns a list of entries, and `close_tab` returns nothing. For all four, the only thing Claude reads is the `browser_state` block.

Six reading members return strings: `read_page`, `get_page_text`, `find`, `read_console`, `read_network` and `javascript_exec`. Their text passes through as it is, with one substitution: an empty string is shown as `(empty)`.

Any member outside those four families, such as `left_click`, returns either nothing or a single line of text. Claude first reads a brief confirmation like `Clicked.`, and the returned line follows in a separate text block.

One rule spans all five families. Whenever a call succeeds, its result closes with a `browser_state` block, which the SDK assembles from the driver's report of the browser's state. Error results differ on this point, since they contain no `browser_state` block.